**Where a session shows its tool permission policy**

The permission policy `{"type": "always_ask"}` and the flag `enabled: true` appear together in the example Managed Agents session, as `permission_policy` and `enabled` inside a `default_config` object. Next to that object is a `configs` array. Both belong to a toolset of type `agent_toolset_20260401`, listed in `agent.tools` of the example response from Get Session (`GET /v1/sessions/{session_id}`), a beta endpoint of the Claude API.